# The mcp-server-dev plugin

`mcp-server-dev` is a plugin kept in the `plugins` folder of Anthropic's GitHub repository `anthropics/claude-plugins-official`, the folder that holds plugins developed and maintained by Anthropic. Its README describes it as a set of skills "for designing and building MCP servers that work seamlessly with Claude."

Three skills make up the plugin: `build-mcp-server`, `build-mcp-app` and `build-mcpb`. They are designed to compose, so that together they form a full build path.

Work begins with `build-mcp-server`, which serves as the entry point. This skill has four jobs. It interrogates the use case. It chooses a deployment model from three options: remote HTTP, MCPB (a local stdio server packaged with its runtime) or local stdio. It selects a tool-design pattern. Finally, it routes the work to a specialized skill, and the other two skills in the plugin are the places it can hand off to.

Some material does not fit in a skill's main instructions, so every skill in the plugin also ships reference files. Taken across the three skills, those files cover five subjects:

1. auth flows (DCR/CIMD)
2. tool-description writing
3. widget templates
4. manifest schemas
5. security hardening

The plugin is therefore arranged in layers: one entry skill that makes the early design choices, two specialized skills that receive handoffs, and reference files behind each skill for the additional detail.